Two leftover `fetch` calls remain in Yuki's migration to typed code. One reads a collection under Claude Platform's /v1/compliance/review path, and the other reads a single record there by ID. She assumed that both would be methods of one object and has been searching for it.

They belong to two neighbouring beta groups in the Anthropic TypeScript SDK, both under `client.beta.compliance.review`. Compliance review notices come as a collection: `notices.list({ ...params })` calls GET /v1/compliance/review/notices and returns a `BetaComplianceReviewNoticesPageCursor`. A compliance review item is read singly: `items.retrieve(itemID, { ...params })` calls GET /v1/compliance/review/items/{item_id} and returns a `BetaComplianceReviewItem`. The notices call needs no leading ID, whereas the items call starts with the item's ID.

```ts
// client: the SDK client; params: each call's request parameters
const notices = await client.beta.compliance.review.notices.list({ ...params });
const item = await client.beta.compliance.review.items.retrieve(itemID, { ...params });
```